Sofia is writing a typed Python tool that registers her company's callback endpoint with its Anthropic organization and edits it later. She annotated every result with one class, and her type checker complains about the registration call.

She is using the beta resource `client.beta.organization.webhooks` in the Anthropic Python SDK, where creation has its own return type. `create(**params)` sends POST /v1/organizations/webhooks and returns a `BetaNewOrganizationWebhookEndpoint`. `retrieve(webhook_endpoint_id)` sends GET /v1/organizations/webhooks/{webhook_endpoint_id}, and `update(webhook_endpoint_id, **params)` sends POST to that same path; both return a `BetaOrganizationWebhookEndpoint`.

```python
webhooks = client.beta.organization.webhooks
new = webhooks.create(**params)  # BetaNewOrganizationWebhookEndpoint
current = webhooks.retrieve(webhook_endpoint_id)  # BetaOrganizationWebhookEndpoint
edited = webhooks.update(webhook_endpoint_id, **changes)  # BetaOrganizationWebhookEndpoint
```

`client` is her SDK client, and `params` and `changes` are her dictionaries of request parameters.